The API primer for Claude ingestion and llms.txt are the two resources that the Claude Platform documentation lists for AI ingestion, meaning that they are intended to be taken in by an AI model. The primer, at https://platform.claude.com/docs/en/claude_api_primer, is a concise API guide meant for ingestion by Claude. The file at https://platform.claude.com/llms.txt is a documentation index optimized for large language models (LLMs).